`shadow_mode` is an optional boolean or null on the `inference_hooks_config_updated` activity returned by the Claude Compliance API at `GET /v1/compliance/activities`. It records whether the organization's Inference hooks run in shadow mode after the change, and it is null when the update did not change that setting. In shadow mode, prompts and files or their details are still sent to the organization's endpoint, but no verdict blocks a request or an upload.